**When does the Message Batches API actually validate the customer ID I put in `anthropic-user-profile-id`: at submission or later?**

Partly at each stage. Unless the workspace has a user profile attached, creating a Claude message batch checks only the format of the user profile ID. A well-formed `uprof_` ID that would fail the rest of the check, such as one from a different organization, still gets the batch created. Each request in the batch then fails with an `errored` result containing an `invalid_request_error`.

So look at the per-request results before you conclude that the ID was accepted. The batch's header also applies to every request inside it, so put only one end customer's requests in each batch.